An organization that wants the Claude Office add-in to send its requests to its own cloud rather than to Anthropic's API can use admin tooling that Anthropic keeps on GitHub in anthropics/financial-services. The administrator registers the marketplace first and installs the plugin second:

```bash
claude plugin marketplace add anthropics/financial-services
claude plugin install claude-for-msft-365-install@claude-for-financial-services
```

The install target joins the plugin name to the marketplace name with `@`. The marketplace is called `claude-for-financial-services`, and the plugin that does the configuration work is `claude-for-msft-365-install`.